`anthropic-efs-ingest` is an example of a fixed IAM role name on a customer-owned Amazon S3 bucket used with Enterprise Frontier Safeguards (EFS, in beta). If your roles have fixed names like this one and the bucket stops working, restore that same setup. Don't move it to a different setup file. The file you deployed is the one to use for reference.